Dragging the edge of Claude's side panel, narrowing the window, and moving a view to full screen are user actions that change an MCP App view (a rendered instance of the app's UI) after it starts. Neither its size nor its display mode stays fixed, so a layout computed once can go out of date. The view should repeat its layout on each `hostcontextchanged` event from the MCP Apps SDK. This TypeScript listens on the view's `App` instance, `app`, and needs version 1.4.0 or later of `@modelcontextprotocol/ext-apps`:

```ts
app.addEventListener("hostcontextchanged", () => {
  const context = app.getHostContext();
  console.log(context?.displayMode, context?.containerDimensions);
  // apply the layout again here
});
```